A backend developer at a health education company has been asked to add a literature search to the company's own web app. Users would type a question, and Claude would answer with papers from the biomedical literature. He needs this to run from code, outside the Claude apps.

Claude's Messages API can connect directly to the PubMed MCP server by means of the MCP connector, the API feature that attaches an MCP server to a request. This lets developers build applications that use PubMed search programmatically. There are two requirements. The first is an Anthropic API key. The second is this beta header:

```
anthropic-beta: mcp-client-2025-11-20
```

The request points to the PubMed MCP server at this URL:

```
https://pubmed.mcp.claude.com/mcp
```

With the key, the beta header and the URL in place, his app can send a research question in a Messages API request that has PubMed attached.